The lead of a team building an invoice-extraction service receives five cost-cutting diffs for its Claude API calls. Before merging anything, he has to ask which ones were actually tested and which are still ideas.

A report from the `/claude-api cost-optimize` workflow answers that on its face, because every proposed change carries one of three tags: "applied and measured", "proposed" or "needs an eval". An eval here is a test set that shows whether output quality holds.

A change tagged "applied and measured" was run with the user's approval and reports two things: expected versus measured cost per task, and whether the pass rate held. Cost and quality are read together because Claude API spend is optimized per completed task. The lead can review the measured diffs on their numbers and treat the other two groups as untested.